A comic book grading service sends several page scans per request and has one hard-coded rule, "5 MB per picture on every cloud reseller." A reviewer asks whether that rule describes the real limits for Claude vision in the Messages API.

It mixes two separate limits. A lower total request size, covering everything sent in one call, is noted on three platforms: Amazon Bedrock, Amazon Bedrock (bedrock-runtime), and Claude Models on Google Cloud (Google managed). The 5 MB per-image limit, measured on the base64-encoded image, is noted only for the two Bedrock variants.

The service needs two checks. On Amazon Bedrock and Amazon Bedrock (bedrock-runtime), it tests each encoded scan against 5 MB and also watches the combined request. On the Google managed offering, the noted constraint is a request size limit lower than the Claude API's. All three platforms take base64 sources only.